**`claude plugin details <name>` in Claude Code**

This command came with Claude Code 2.1.139 on May 11, 2026:

```
claude plugin details <name>
```

It printed the named plugin's component inventory along with its projected token cost per session. Three days later, version 2.1.142 (May 14, 2026) extended the output to include any LSP (Language Server Protocol) servers that the plugin provides, and the details pane of `/plugin` received the same addition.